**Q: I use Claude for M365 on my desktop and on my laptop, and I assumed Anthropic kept everything backed up and synced. Why are my desktop conversations missing on the laptop?**

They're missing because Claude for M365 doesn't sync them. The add-in keeps chat history, uploaded skills, connector registrations, and sign-in credentials on the device where they were created. Anthropic does not back up that data, and it doesn't travel between devices or between browsers, so your desktop and your laptop each hold a separate set.

There is one exception: a skill that you save to your Claude account does sync. A skill that you only uploaded to the add-in or saved locally stays on that device.